**We always accept minor version bumps without review, since minors never break anything. Same deal for the `anthropic` crate?**

That assumption doesn't hold for this crate yet. The Anthropic Rust SDK, the async library for calling the Claude API from Rust, is in beta. Until it reaches version 1.0, breaking changes are allowed to ship in minor releases. Code that builds against one minor version may therefore need edits after you move to the next one. If your team merges dependency updates automatically, treat a pre-1.0 minor bump of `anthropic` as an update that deserves a review and a test run before it goes out.